**`.claude/settings.json` permission rules and `--disallowedTools`**

`.claude/settings.json` became a place to save shared project permission rules in Claude Code 0.2.67, released on April 17, 2025. Eight days later, on April 25, 2025, version 0.2.82 added support for the `--disallowedTools` flag. That later version also renamed tools for consistency: LSTool became LS and View became Read, among other renames.